End-to-end verification of a connected Claude Tag gateway, as described in the README of anthropics/claude-tag-wif-gateway-sample, starts with a new thread in a channel under the gateway's scope. There an admin asks, using the README's placeholder address, "@Claude call GET /list-services on https://gateway.example.com and tell me what it returns". The admin then confirms that the gateway's authorization log shows an accepted token whose subject mapped to the expected principal. Rejection of wrong audiences, issuers, signatures and expired tokens is covered by the sample's test suite.